Bringing Claude Tag into an existing Slack DM with a colleague doesn't work, and no Claude admin setting alters that. The restriction comes from Slack, which lets agents like Claude join a DM only when the conversation is first created. An `@Claude` mention in an older DM therefore never gets to Claude and draws no answer. Slack shows this notice instead: "Agents can only be added at the start of direct messages."